# How to get earlier text back into the Claude Code prompt

Claude Code offers several ways to recover something you typed. Pick the procedure that matches where the text went.

## A draft you just cleared
`Ctrl+C` clears the prompt input when nothing is running. If you haven't typed anything since, press `Up` a single time on the empty prompt and the draft returns. You need Claude Code v2.1.288 or later.

## A draft you cleared before sending something else
On v2.1.292 or later, press `Up` to step back to the draft even after you've sent a message or command. The ten most recent cleared drafts of the current session are kept, including their pasted text and images. They are discarded when you exit, so retrieve any you need first.

## A prompt you already sent
Press `Up` to walk through your prompt history, which includes prompts from past sessions of the same project. A prompt submitted twice in a row is stored once, so the next `Up` lands on the previous distinct prompt.

## A prompt you remember only by what you pasted
Suppose you pasted a long error log and recall one word from it, such as `segfault`.

1. Press `Ctrl+R` to search your history.
2. Type the word from the paste.

Finding prompts this way requires v2.1.314 or later.

## Resubmitting a prompt with a paste in it
A recalled prompt that included pasted text goes out with the full pasted content again when you resubmit it. If that content has been cleaned up in the meantime, Claude Code does not send the literal `[Pasted text #N]` placeholder.